**Before installing a Claude Code plugin in a managed environment**

Asking the administrator first is the recommended step when a Claude Code user in a managed environment wants a third-party plugin. The reason is that Anthropic does not review or sanction community plugins, a group that includes "ralph-wiggum". The iMessage plugin is not in that group, since it is distributed through the official marketplace, which is named `claude-plugins-official`.